`claude plugin eval` gained a git version requirement in Claude Code 2.1.283 (September 25, 2026). When git is installed, the command requires git 2.31 or later. A run on an older git is refused, and the refusal message names the version. The requirement is conditional on git being installed on the machine.

```bash
claude plugin eval
```